# Choosing the standard or beta batch interface in the Claude API PHP SDK

A Message Batch bundles multiple Claude API message requests. The PHP SDK exposes batches at two paths: `$client->messages->batches` and `$client->beta->messages->batches`.

**When no `betas:` argument is involved,** the standard path covers creation and results:

```php
$batch = $client->messages->batches->create(requests: [
    ['customID' => 'req-1', 'params' => ['model' => 'claude-opus-5-6', 'maxTokens' => 1024, 'messages' => [...]]],
]);
```

**When you need to pass `betas:`,** use the beta path. It accepts that argument on `create()` and also on `resultsStream()`. Below, `$betas` is a placeholder for the value your application passes.

```php
$batch = $client->beta->messages->batches->create(
    requests: [
        ['customID' => 'req-1', 'params' => ['model' => 'claude-opus-5-6', 'maxTokens' => 1024, 'messages' => [...]]],
    ],
    betas: $betas,
);

// After the batch has ended:
foreach ($client->beta->messages->batches->resultsStream($batch->id, betas: $betas) as $entry) {
    echo $entry->customID, "\n";
}
```

The names carry over unchanged from one path to the other, so the same habits apply to both:

- The list of requests goes in the named argument `requests:`.
- An entry pairs an identifier, `customID`, with a `params` array of message parameters.
- Results are fetched with `resultsStream()`. Calling `results()` is a mistake, because that method does not exist.

Moving existing batch code to beta means inserting `->beta` after `$client` and supplying `betas:` at the two calls that take it.